Tomás is designing a database table to mirror the invoices his accounting app uploads to the Claude API. He copied one sample ID, counted its characters and was about to make a fixed-width column.

List Files (`GET /v1/files`) in the beta Files API defines what each metadata object contains, and it argues against that column. `id` is a unique identifier whose format and length may change over time, so a flexible text column is safer. The other core fields are `type` (always `"file"`), `created_at` (an RFC 3339 datetime string), `filename` (the original filename, 1 to 500 characters), `mime_type` (1 to 255 characters) and `size_bytes` (the size in bytes).

```json
{
  "id": "file_011CNha8iCJcU1wXNR6q4V8w",
  "created_at": "2025-04-15T18:37:24.100435Z",
  "filename": "document.pdf",
  "mime_type": "application/pdf",
  "size_bytes": 102400,
  "type": "file"
}
```